A media company's usage-review tool stores some Claude organizations by their `org_`-prefixed ID, copied from another Anthropic API, and others by bare UUID. The developer is about to write a conversion step so that per-organization queries use one format.

For filtering, the Compliance API makes that step unnecessary. The `organization_ids[]` filter accepts either the organization's `uuid`, as returned by List organizations, or the `org_`-prefixed form. The filter exists in three places: Activity Feed queries, retrieval of chats and messages, and the remote session list. The tool can pass whichever identifier it has stored.

The local session list is the exception, because it has no organization filter. Session records carry `organization_uuid`, which equals the organization's `uuid`, so the tool can group local sessions by that field after fetching them.